`toolset_name` is the field on Claude's `tool_use` blocks that tells apart calls to member tools sharing a name, such as `screenshot` or `key`. It matters when the browser use tool, suited to tasks that stay inside webpages, is declared in the same request as the computer use tool (`computer_toolset_20260801`). The two toolsets work independently, each in its own coordinate frame. Computer use calls carry `"toolset_name": "computer"`.